**How much video can a browser tab carry?**

Amara manages the product for an online events company. Her client wants many speakers on screen at once inside a web page, surrounded by panels that keep moving and updating, and expects it all to run lightly.

The Zoom plugin for Claude, kept in Anthropic's knowledge-work-plugins repository, addresses this in its reference "Web: Performance and CPU (Meeting SDK)". Its first general lever is to prefer realistic expectations, because "browsers + multi-video rendering are CPU-heavy."

The second lever concerns the page itself: avoid extra DOM or layout work around the meeting container. The DOM is the browser's tree of page elements, and the meeting container is the element that holds the Zoom meeting. Amara tells the client that showing several videos in a browser costs real CPU, and asks her developers to cut the element updates and layout changes beside the meeting.